**Hi! I'm new to Claude Managed Agents. Some of my agent's tools need confirmation and some just run. Can my traces show me which was which?**

Yes. Look at `anthropic.tool.evaluated_permission` on the OpenTelemetry tool spans. It records the result of evaluating the permission policy for that tool use, and it has one of two values: `allow` or `ask`.

The attribute exists only on tool spans that the Claude API emits in Managed Agents sessions, so SDK tool spans and Messages API tool spans don't have it. Denied tool uses won't show up this way: the API emits no tool span when the server denies the use under the `auto` permission policy or when your application denies it in a `user.tool_confirmation` event.